# What the `oss-review` skill does

The `oss-review` skill belongs to the `ip-legal` (IP Counsel) plugin in Anthropic's GitHub repository anthropics/claude-for-legal. It runs an open source license compliance check on a dependency list, a single library, or outbound code. It is meant for three situations: reviewing a manifest, SBOM (software bill of materials) or repo for copyleft obligations and license compatibility, answering whether a library can ship, and preparing code to be open-sourced.

## Classification

Each package is placed in one of six categories: permissive, weak copyleft, strong copyleft, public domain, non-OSI, or unknown. Two of these get special flags. A package whose license is unknown is marked "needs review" and is not treated as permissive by default. Non-OSI licenses, meaning source-available licenses outside the Open Source Initiative's definition, are flagged because, as the skill states, "these are not open source." It names SSPL, BUSL, Commons Clause, Elastic License and fair-source.

## Recommendations

After classifying dependencies by license family, the skill maps their obligations to the deployment model, which is how the code will be delivered. It then recommends actions from a set of five: comply, replace, remove, seek legal review, or seek commercial license. These appear in a memo that a lawyer, or an engineer with attorney access, can act on.

## Limits

The skill calls its result a first-pass classification. Copyleft analysis depends on the deployment model, the degree of linking, the jurisdiction, and sometimes on legal questions that have not been tested in court, notably AGPL's "interacts over a network" and GPL-3.0's patent clause. An attorney evaluates anything classified as strong copyleft or license-unknown before the dependency ships or the code is released. In the skill's words, "The skill reports what it found; the lawyer decides what to do."